**Q: Quick design check: my backend uploads a user's file to the Claude Files API, returns the file ID to the browser, and the browser sends it back with each question. Any problem?**

Yes. An application should never accept `file_id` values from end users or other untrusted sources, and a browser request is such a source.

The Claude Files API scopes files to the workspace, with no per-user scoping. Your API key can access every file in its workspace, so a user who submits someone else's file ID could read content that the other person uploaded.

Treat file IDs as server-side references. Keep the mapping between your users and their files in your application, and have the backend look up the right `file_id` for the user before it builds the Messages request.